The Claude Enterprise plan is billed in USD. The currency is the same for both plan types, self-serve Enterprise and sales-assisted Enterprise. This matters for organizations that are moving up from a Claude Team plan: if the Team plan is billed in a currency other than USD, the organization has to contact Anthropic's Sales team to upgrade to Enterprise.